An agent that feels slow because it consults the model again after every single lookup is paying for one round trip per tool call. The Claude API offers a way to drop those repeated samples: let Claude put the calls into code and execute that code in a sandboxed container, so the lookups proceed without the model in between. This is programmatic tool calling, the better fit than traditional tool use for call-heavy workflows. It relies on code execution tool version `code_execution_20260120` or a later one, and Claude Haiku 4.5 does not support it.